# Troubleshooting: errors and lost reasoning when replaying Claude API history

These entries cover models with preserved thinking (Claude Fable 5.2, Claude Mythos 5.2, Claude Fable 5.1, Claude Mythos 5.1, Opus 5.5+, Sonnet 5.5+, Claude Haiku 5.5). The API binds each `thinking` block to the conversation that produced it. When the replayed conversation differs, reasoning after the edit is dropped (`drop_block`) or the request fails (`error`).

**Symptom: a 400 appears right after you add a `role: "system"` message to `messages`.**
Look at the message before it. A mid-conversation system message is accepted only after a user message, or after an assistant message whose ending is a server-tool result. Anywhere else the request is rejected with a 400 for placement; this is not a binding failure. Move the message to a legal position.

**Symptom: thinking breaks on the request after a system message was sent.**
The likely cause is that the message was added while building the request and never saved. Every mid-conversation system message has to be stored with the transcript and sent again on later requests. Check sub-agent transcripts too, since the rule applies to them equally.

**Symptom: thinking breaks although no code edits history on purpose.**
Find out whether history is loaded into ORM objects or dataclasses, or passed through a "normalize" function, and then serialized again. Such a round trip shifts interior whitespace, number formatting, key coercion and string-versus-block shapes. The check forgives only a limited set of differences.

The fix is to save `messages` exactly as sent and assistant content exactly as received. Leave text blocks untrimmed, and echo `tool_use.input` as the API produced it. If your tool runner needs cleaned-up arguments, keep a separate normalized copy for execution and return the original in the history.